A consultant, Rafael, builds admin tooling for several clients. One client uses Claude Enterprise, another has only a Claude Console organization for calling the API, and a third uses Claude Enterprise with HIPAA readiness turned on. He wants to offer all three a report on which directory integrations their people have asked for.

That report relies on the Connectors API, for example its Get Connector Request endpoint, `GET /v1/organizations/connector_requests/{directory_connector_id}`. The Connectors API is in beta and available to Claude Enterprise organizations only. It is not available to Claude Platform (Claude Console) organizations, and it is not available to organizations with HIPAA readiness enabled.

Of Rafael's three clients, only the first qualifies. For that client, his tool needs an accepted credential, such as an Admin API key with the `read:connectors` scope, and must send `anthropic-beta: ce-connectors-2026-09-16` with every request.